`BetaOrganizationRateLimit` is the object type of each entry returned by `GET /v1/organizations/rate_limits`, the Claude API's beta List Organization Rate Limits endpoint. The response places these entries, one per rate-limit group, in an array named `data`, next to a `next_page` cursor. Every entry carries five fields: `type`, which is always `"rate_limit"`, plus `id`, `group`, `limits` and `models`. The shape, with placeholder values:

```json
{
  "data": [
    {
      "id": "id",
      "group": {
        "id": "id",
        "display_name": "display_name",
        "type": "model_group"
      },
      "limits": [
        {
          "type": "type",
          "value": 0
        }
      ],
      "models": [
        "string"
      ],
      "type": "rate_limit"
    }
  ],
  "next_page": "next_page"
}
```